**Does `max_tokens` cap only the visible answer, or the reasoning too? Asking about Claude Fable 5.2.**

Both. On Claude Fable 5.2, thinking tokens count toward `max_tokens`, and adaptive thinking, where the model determines when and how much to think, is always on. With a small limit, the reasoning can use up the whole allowance. The response then ends after a `thinking` block, before any text, with `stop_reason: "max_tokens"`.

There are two fixes. Raise `max_tokens` so that it leaves room for the thinking as well as the answer, or choose a lower effort level, since the effort parameter controls how deeply the model thinks. A manual budget isn't available: `thinking: {type: "enabled", budget_tokens: N}` returns a 400 error on Claude Fable 5.2.